The same set of speed changes may be tested on several Claude model, effort and thinking configurations in turn, but one item in the set is redone each time. Which effort levels are accepted is a property of the configuration, so values chosen for individual messages under one cannot be assumed to suit the next. Before the set runs, they are brought into line with that configuration's own accepted levels. The item is per-message effort, and a measured latency search for a Claude API workload resets it per configuration.